The test results for a résumé-critique service made no sense to its developer. One trial used a different résumé, another a different model, a third a smaller token limit, and each also used a different spending setting. Nothing showed which change moved the numbers.

On the Claude API that setting is effort, which governs how many tokens Claude spends on a response. A fair comparison changes it alone. Anthropic's Python example holds the model (`claude-opus-5-6`), the prompt and `max_tokens=16000` constant in every request:

```python
client = anthropic.Anthropic()
prompt = "Critique this résumé summary: ..."

for effort in ("low", "medium", "high", "xhigh", "max"):
    response = client.messages.create(
        model="claude-opus-5-6",
        max_tokens=16000,
        output_config={"effort": effort},
        messages=[{"role": "user", "content": prompt}],
    )
```

Only `effort` differs from one request to the next. Runs still vary, so the developer should repeat this across many résumés and compare averages, removing any level the chosen model lacks.